**Q: I'm new to Claude Managed Agents. I listed my session's threads and several show the same agent. Shouldn't it be one thread per agent definition?**

It isn't necessarily one-to-one. In a multiagent session of Claude Managed Agents (beta), the agent on the primary thread (the session-level event stream) can call multiple copies of a single subagent. That creates several session threads that are all associated with one `agent`. Repeated agent names in your thread list are therefore expected when the primary thread's agent has called the same subagent more than once. Those threads are child threads, and a session can have at most 25 child threads at a time.